**Worked example: researching one company with Specter in Claude**

An analyst at an investment firm uses Specter, the company discovery and research plugin for Claude. Specter's marketplace listing says the plugin helps users spot fast-growing companies, founders building in stealth and emerging investor interest. Suppose a fast-growing company has caught the analyst's eye and she wants to learn more about it.

By Specter's account, the plugin lets her explore funding histories, talent moves, revenue and valuation estimates, and competitors. Her questions can be matched to the plugin's company tools by their names.

For general background, the names to note are `get_company_profile` and `get_company_intelligence`. Her question about past financing points to `get_company_funding_rounds`, and two related names, `get_company_acquisitions` and `get_company_ipos`, refer to other corporate events. On size, the matching names are `get_company_latest_revenue` and `get_company_latest_valuation`. The listing speaks of revenue and valuation as estimates, so she records such figures as estimates. Rivals correspond to `get_company_competitors`. Two more company tools carry the word "signals": `get_company_news_signals` and `get_company_investor_interest_signals`.

Her research then turns from the company to an investor connected with it. The plugin has three investor tools for that direction of inquiry. One is `get_investor_profile`, another is `get_investor_funding_rounds`, and the third is `get_investor_interest_signals`. Funding rounds and investor interest therefore each have one tool named for the company side and one named for the investor side.